**I forgot the flag names for creating a session. Fastest way to get them back?**

*I used `ant` to start a session a while ago and can't recall how the environment was passed. I tried `ant --help` hoping it would jog my memory.*

At the top level, `ant --help` is the command for the resource list. Flags and parameters belong to individual subcommands of the `ant` CLI, and you see them by typing the subcommand and appending `--help`. Sessions are a beta resource, so the command carries the `beta:` prefix:

```bash
ant beta:sessions create --help
```

The flag you were after is `--environment-id`. Any other subcommand answers the same way, including nested resources written with colons, such as `ant beta:sessions:events list --help`.